# Steps 4 to 8 of the early reachability audit, in order

The attack-surface-analysis skill in the Claude Security plugin for Claude Code runs its early reachability audit as stage 2. After the first three steps have inventoried entry points, recovered the boundaries and traced the paths reachable before them, five steps remain.

**Step 4, compare ordering.** Implemented message ordering is checked against required ordering. Three shapes of gap are examined: missing state guard, parse before state check, and out-of-order or repeated transitions.

**Step 5, measure.** Claude is told to record each item's sensitivity properties and its complexity numbers, to name how each measure was taken, and to write n/a where a measure does not fit the language or format. Counting is done by reading, with the text tools that SKILL.md allows, and no complexity tool is run.

**Step 6, classify and rank.** Items receive an intent class and a place in the ranked inventory.

**Step 7, validate adversarially.** Every finding goes to a clean agent that sees the claim and its coordinates, never the trace or notes. Confirmed findings alone enter the report and counts, while refuted and unresolved items are recorded apart. Inventory items that are not findings keep their recorded traces, and the clean agent's time goes to the findings.

**Step 8, hand off and report.** Stage 3 receives `handoff.md`. It holds the pin that reachability claims are relative to, the entry points, one authentication boundary location per mechanism with file:line, a state machine summary covering state variables and dispatch structure, the security enforcement points, intended-early and unintended-early counts, summary numbers, and open items. The step ends with an instruction to stop before publishing or reporting anything, because vulnerability reports, public patches, and maintainer contact are the user's.